**Is Claude tracing tied to some Anthropic-specific export format, or is it a standard protocol on the wire?**

It's a standard. The Claude API and the Anthropic SDK trace Messages API requests, tool uses and Managed Agents sessions with OpenTelemetry (OTel), a vendor-neutral standard that most observability platforms support. To receive those traces, a platform must accept OTLP, the OpenTelemetry Protocol. Anthropic names partners such as Datadog, Honeycomb and Langfuse, but they are examples of OTLP-capable platforms and don't mark the boundary of what works. The spans also carry attributes from the GenAI semantic conventions, so a platform that supports those conventions can recognize them without extra setup.